`AgentCreateParams` holds what defines the agent in the minimal Claude Managed Agents (beta) Java example: `.name(...)`, `.model(...)` with `claude-opus-5-6`, `.system(...)` and the toolset given to `.addTool(...)`. Its counterpart, `SessionCreateParams`, holds a different set: `.agent(...)` for the agent reference, `.environmentId(...)`, `.asyncTools(...)` and `.title(...)`. Model, system prompt and tools therefore live on the agent object. A session can override them for itself alone by using the `agent_with_overrides` form of `agent`.